Marek, a data engineer, wrote a script for the bar at the bottom of Claude Code that adds three input counts by hand to show how many input tokens are in play. He can drop the arithmetic. The status line JSON that Claude Code sends to his script on stdin already holds that sum: `context_window.total_input_tokens` equals `input_tokens` plus `cache_creation_input_tokens` plus `cache_read_input_tokens`. With 8,500 input tokens, 5,000 written to cache and 2,000 read from cache, the field shows 15,500.

```bash
input=$(cat)
echo "$input" | jq -r '.context_window.total_input_tokens'
```

The companion field works differently. `context_window.total_output_tokens` is the output tokens from the most recent response, so Marek should label it as the last response's output in his display.